An engineering lead keeps a spreadsheet of every Model Context Protocol (MCP) capability his desktop client relies on. The status column has filled up with labels such as "fine", "shaky" and "sort of old", and nobody on the team agrees on what they mean.

SEP-2596, the MCP feature lifecycle policy created on 2026-04-17, gives him a fixed vocabulary. A specification feature is in exactly one of three states: Active, Deprecated or Removed. No feature holds two at once.

An Active feature is part of the Current specification revision and has no planned removal. The expectation on implementers is to implement it per its normative requirements. He can replace the home-made labels with these three values, and rows marked Active call for correct implementation, with no retirement to schedule around. To assign each state he should use the current MCP specification and its changelog, because SEP-2596 is a historical record.